**Where to read plugin data in Claude Enterprise**

A developer who wants to see which plugins and plugin marketplaces a Claude Enterprise organization has won't find them among the Compliance API's own endpoints. That data lives on the Admin API side. Existing compliance credentials still reach it: for as long as the Compliance API is on, a Compliance Access Key scoped with `read:compliance_org_data` is accepted for reads. The endpoints to call with that key are the read endpoints of the Plugins API.